**Q: A colleague told me email threads are read-only in the Zoom Mail API, so I can only list and fetch them. Is that accurate?**

No. The Zoom Mail API reference in the Zoom plugin's rest-api skill (GitHub repository anthropics/knowledge-work-plugins) lists six operations under its Threads tag, and only two of them, list and get, are reads. The other four change things: delete, update (through a `modify` path), trash and untrash.

Every one of the six sits under `/emails/mailboxes/{email}/threads`. Their operation IDs are `list_email_threads`, `get_email_thread`, `delete_email_thread`, `update_email_thread`, `trash_email_thread` and `untrash_email_thread`. The reference generates its methods and paths from the official Zoom API Hub `paths` object, and it recommends confirming each operation's scopes on the API Hub page before implementation.